An infrastructure engineer at a game studio is listing where Claude's sessions run for each Slack workspace and notices that the identifiers come in two forms. The field is `settings.environment_id` on `anthropic_beta_claude_tag_slack_workspace`, a data source in the Anthropic Terraform provider, and it is a single read-only string that can hold either of two things.

A value starting with `env_` is the environment Claude's sessions run in. A value starting with `ccpool_` is the identifier of a self-hosted runner pool. The prefix is enough for the engineer to sort the workspaces into the two groups. The nearest settings level that sets `environment_id` decides it, so to see what applies once the organization's Slack defaults are counted, he reads the workspace with `include_inherited = true`.